**Giving LlamaIndex a Claude API key**

A LlamaIndex agent that uses Claude as its LLM needs a Claude API key. In the Claude Cookbook's March 2024 ReAct agent notebook, written in Python, the key is not passed as an argument when the LLM is created, since that call receives only a model name. The notebook instead places the key in the process environment beforehand, under the name `ANTHROPIC_API_KEY`.

```python
import os
from llama_index.llms.anthropic import Anthropic

os.environ["ANTHROPIC_API_KEY"] = "YOUR Claude API KEY"
llm = Anthropic(model="claude-opus-5-5")
```